Sending extra values in the `anthropic-beta` header when Terraform reads an Anthropic plugin marketplace is done with a list of strings on the data block. Those strings go out alongside whatever the Anthropic Terraform provider already has in its own `betas`. The argument on the data block is also called `betas`, and it is one of the two optional arguments of `anthropic_beta_plugin_marketplace`; the other is `organization_id`.

```hcl
data "anthropic_beta_plugin_marketplace" "with_betas" {
  marketplace_id = "marketplace_..."
  betas          = ["...", "..."] # placeholders
}
```